Fallback, for Claude Opus 5.6, means retrying a refused request (one that returned `stop_reason: "refusal"`) on a different model. It comes in two approaches: server-side fallback, which is in beta, and client-side fallback. Three models are permitted as fallback models for Claude Opus 5.6:

- `claude-opus-5-5`
- `claude-opus-5`
- `claude-opus-4-8`